**Q: If I turn effort down on the Claude API, am I only cutting back the thinking, or the whole reply?**

The whole reply. Effort sets how many tokens Claude spends on its entire response. Thinking, the work Claude does before it answers, is one part of that spend, so effort covers how often Claude thinks and how deeply it goes, but its scope is wider than thinking alone.

Keep the two concepts apart when you tune a request. Thinking is an activity: Claude reasoning through the problem ahead of the answer. Effort governs token spend across the full response, with the frequency and depth of thinking included in it.